**What does "adaptive" actually mean for Claude's thinking? Some prompts in my PHP app are trivial and others are hard, and I can't predict which will arrive.**

With adaptive thinking, Claude decides dynamically when to think and how much, so you don't choose a token budget for each prompt. It is the recommended extended thinking mode for Claude 4.6 and later models. A request with the Anthropic PHP SDK:

```php
$message = $client->messages->create(
    model: 'claude-opus-5-6',
    maxTokens: 16000,
    thinking: ['type' => 'adaptive', 'display' => 'summarized'],
    messages: [
        ['role' => 'user', 'content' => 'Solve: 27 * 453'],
    ],
);
```

The `display` key is optional and asks for summarized thinking text, which Claude Opus 5.6 otherwise leaves empty. Models older than Claude 4.6 use the budgeted mode, `['type' => 'enabled', 'budgetTokens' => N]`, instead.